**I only save one expiry per customer. Am I missing something?**

*After refreshing a customer's tokens I store `now + expires_in` once the response is parsed.*

Two corrections apply for Linked billing in Claude Platform OAuth (beta). First, the response gives two lifetimes: `expires_in` for the access token and `refresh_token_expires_in` for the refresh token, and you store an expiry for each. Second, count both from when you sent the refresh request, so capture the time before the call. A Python sketch, where `request` is the refresh body posted to the token endpoint:

```python
issued_at = int(time.time())
response = httpx2.post(TOKEN_URL, json=request, timeout=REQUEST_TIMEOUT)
body = response.json()
expires_at = issued_at + body["expires_in"]
refresh_expires_at = issued_at + body["refresh_token_expires_in"]
```

Error handling is omitted here.